The author of a command-line logging tool keeps strings in his code that contain raw terminal escape bytes. He reads scan reports in his shell and worries that a quoted snippet could scramble the screen or hide text from him.

The Claude Security plugin for Claude Code addresses this in `report-spec.md`, the rules for writing `CLAUDE-SECURITY-RESULTS.md`. The report may contain no control characters other than `\n` (newline) and `\t` (tab). The spec's reason is that the report is read in a terminal, where an escape sequence can rewrite what a human sees.

When such a byte genuinely appears in the scanned code, the spec tells the report writer to describe it rather than reproduce it. A finding about one of his strings should therefore say in words which byte is present.